**The `resumption-2026-10-08` header on every batch**

`resumption-2026-10-08` is the beta header for Resumable Messages, the Claude API feature that lets a paused turn be continued with a token. For Message Batches, the header is sent at batch creation, and it's needed each time: on the batch where a turn starts and on each later batch that resumes it. Developers who work through the SDK instead of raw HTTP use the beta batch methods for these calls.